Anthropic's query-length recheck on DeepResearch Bench II tested whether trimming searches over 120 characters at the last whole word had affected Claude Fable 5.2, which saw 57% to 59% of its searches cut. On November 6 and 7, 2026, Fable 5.2 and Claude Opus 5.5 each ran three times in each of two sets. Over the 43 tasks scored in both, Fable 5.2 at `high` effort trailed by 0.9 points with cutting (95% interval 1.0 above to 2.7 below) and by 1.9 with long queries refused. The 1.0-point difference (0.8 smaller to 2.8 larger) was not a measurable change.